**The pattern-based fallback for sample size**

The pattern-based approach is what the clinical-trial-protocol skill in Anthropic's anthropics/healthcare repository tells Claude to use if `scripts/sample_size_calculator.py` fails. Claude looks at similar trials found in the skill's Step 1 research and uses their enrollment numbers. It must also add a prominent disclaimer that identifies those trials by NCT number: "Sample size calculation could not be performed. Enrollment target based on similar trials: [NCT numbers]. Requires biostatistician review and validation."